**admin.claude.com and cross-organization Admin API keys**

admin.claude.com is where you create Admin API keys that work across all organizations under a parent. This is part of Centralized Management, which left beta on December 8, 2026. Two conditions apply: the parent organization must be enrolled, and it must include a Claude Enterprise organization. New Admin API keys from claude.ai or the Claude Console cover one organization, while existing keys kept their access.